**Does Managed Agents check custom tool calls before they hit my backend, or is that on me?**

By default nothing checks them. Custom tools in Claude Managed Agents (beta) start with the `always_allow` permission policy, which hands every call to your application unchecked. The recommended setting is `auto`, so the server evaluates each call and can allow it, deny it or pause it. Pick `always_ask`, which holds calls for approval, when a tool's effects can't be undone or when relayed end-user text alone shouldn't be able to trigger it.

Part of the job stays with you under any policy. Your application is what executes a custom tool, so it must look at each call's outcome and run only those that are allowed.